"Start your journey" is the first group in the Claude Academy course catalog and holds five courses. Claude 101 has 13 lessons and takes 2.5 hr. Claude Code 101 has 12 lessons and takes 1.5 hr. Introduction to Claude Cowork has 14 lessons and Introduction to Claude Tag has 11, with each listed at 2.5 hr. Claude Platform 101 has 13 lessons over 1.5 hr. All five include 1 quiz and offer a completion badge.